**Decision guide: does Specter fit the task?**

A team considering Specter, a plugin that the Claude marketplace labels "Company discovery & research," can check its needs against what the listing claims. Four questions cover the main points.

**Is the subject a company, a founder or an investor?** Those are the three subjects that Specter lets users discover and research directly in Claude. The plugin draws on Specter's own proprietary data and on live signals.

**What kind of detail is needed?** Specter's listing says users can explore a specific set of topics: competitors, talent moves, funding histories, and estimates of revenue and valuation. A team that wants revenue or valuation figures should note that Specter describes them as estimates.

**Does the team want an introduction to the people involved?** The listing describes network tracking for this purpose. According to Specter, the feature lets a team see how its members are connected to the people behind a business, and it helps find warm introduction paths, which are routes that pass through those connections.

**How does the team want to work?** Users state what they are after in plain English. Without leaving the conversation, they can find contact details, assemble lists of companies and people, and return to saved searches to see new matches.

Each capability above is Specter's own description of its plugin, as published on its Claude marketplace page.